Restricted organizations, in the Claude Enterprise Analytics API's known limitations, are those that use customer-managed encryption keys or fall under some other data-handling restrictions. For them, three connector numbers can be low on any date: `distinct_connectors_used_count` in user activity (in `cowork_metrics` and `chat_cowork_unified_metrics.sessions`), plus each connector's `distinct_user_count` and `unclassified_call_count` in connector usage. An organization that wants to know whether such a restriction applies to it asks its Anthropic account team.